**In my Go report, some Claude Tag credentials show `PathPrefixes` as `nil`. Does that mean they apply to every path on the host?**

Not necessarily. If the credential's `ReadOnly` field is `true`, the paths are simply not shown. The Claude Tag API (beta, Claude Enterprise organizations only) doesn't reveal which paths a read-only Bundle credential matches, so `path_prefixes` is always `null` for it. That appears as `nil` in Go and Ruby, `None` in Python and Rust, and `Optional.empty()` in Java. The field is named `PathPrefixes` in Go and C#, and `pathPrefixes` in Java and PHP.

An empty list is what matches every path. For a read-only credential, label the paths as unknown in your report and check them in claude.ai.